**Q: I keep seeing "Preset CLI Skills" in the Claude marketplace. What is it actually for?**

Preset CLI Skills is a plugin listed in the Claude marketplace on claude.com. It supplies Preset skills for work done through a command-line interface (CLI), and the tool behind those skills is the `sup` CLI. The listing names three kinds of workflow that the plugin covers: explicit shell work, scripting, and CI/CD (continuous integration and delivery) workflows. In each case the `sup` command drives the workflow. If your task involves `sup` in a terminal session, in a script or in a CI/CD pipeline, it falls within what the Preset CLI Skills listing describes.